**`RenderToWindow`: GDI rendering of converted frames**

`RenderToWindow` is the GDI function that the Zoom plugin's Windows Video SDK skill uses to draw RGB frames converted from raw YUV420. After `GetDC`, it fills a `BITMAPINFO` describing a top-down, 24-bit, `BI_RGB` image; the negative height is what makes it top-down.

```cpp
BITMAPINFO bmi = {};
bmi.bmiHeader.biSize = sizeof(BITMAPINFOHEADER);
bmi.bmiHeader.biWidth = width;
bmi.bmiHeader.biHeight = -height;  // Negative for top-down
bmi.bmiHeader.biPlanes = 1;
bmi.bmiHeader.biBitCount = 24;     // 24-bit RGB
bmi.bmiHeader.biCompression = BI_RGB;
```

It then calls `StretchDIBits` with `DIB_RGB_COLORS` and `SRCCOPY` to scale the frame to the client rect, and finishes with `ReleaseDC`.